**Context consumed before an agent starts working**

A Claude Agent SDK agent connected to several tool-heavy MCP servers can begin with a significant share of its context already spent. This occurs when tool schemas are loaded upfront, because all schemas from each server then ride along in every request. By default the SDK avoids the cost by holding MCP schemas back until they are needed, a feature called MCP tool search. Upfront loading applies only if tool search is off or has fallen back to it.